`user_consent_recorded` and `user_consent_revoked` entries come back from `GET /v1/compliance/activities`, the Compliance API Activity Feed, on one condition: the activity has an `organization_id`. Without that value the feed does not return the consent activity. The recording date makes no difference, so the condition holds equally for old consent activities and for recent ones.